**Command channel lifecycle in the Zoom Video SDK on Linux**

The Zoom Video SDK command channel, which carries custom data between participants, goes through five steps on Linux as the Zoom plugin's example describes them:

1. Calling `joinSession()` connects the channel automatically.
2. `onCommandChannelConnectResult(true)` fires when the channel is ready.
3. Commands go out through `sendCommand(nullptr, msg)` or `sendCommand(user, msg)`.
4. Incoming commands arrive in the `onCommandReceived(sender, command)` callback.
5. Leaving the session disconnects the channel.